A cancel button in a chat app may appear broken when the Claude Managed Agents session behind it is idle with `stop_reason: budget_reached`. The request goes through, but the session stays as it was and its event list gains no entry. That is the expected result when all threads are paused at the cap: the platform accepts a `user.interrupt`, ignores it and does not store it. To move the session forward, the app has to raise the budget or remove it.